Claude Mythos 5.1 can change effort partway through a conversation on one of the two Bedrock listings, and it shares that listing with only Claude Opus 5.5 and Claude Fable 5.1. The capability is per-message effort, a beta Messages API feature driven by a `system` message. The three-model listing is Amazon Bedrock. It should not be confused with Amazon Bedrock (`bedrock-runtime`), which has its own list of six models and omits Claude Mythos 5.1.